Noor leads a small web team and keeps a checklist of security problems in a shared note. Every time she runs her agent, built on the Claude Agent SDK, she pastes the checklist into the prompt by hand. An Agent Skill removes that step. A skill is a directory holding a `SKILL.md` file, created on disk because the SDK offers no programmatic API for registering skills. The file opens with YAML frontmatter between two `---` lines, giving a `name` and a `description`, and continues with Markdown instructions. Noor saves her checklist as `.claude/skills/security-check/SKILL.md`:

```markdown
---
name: security-check
description: Run a security vulnerability scan
---

Analyze the codebase for security vulnerabilities including:
- SQL injection risks
- XSS vulnerabilities
- Exposed credentials
- Insecure configurations
```

The `description` line matters most, since it determines when Claude invokes the skill.